To learn which component blocked a tool call, a TypeScript Agent SDK application reads `decision_reason_type`, whose values include `"rule"`, `"mode"`, `"classifier"` and `"asyncAgent"`. Readable wording may accompany it in `decision_reason`. Both fields can be absent, as can `agent_id`, which is set for calls made inside a subagent. Always present are `tool_name`, `tool_use_id` and `message`, the last holding the rejection text that the model received. All of these are fields of `SDKPermissionDeniedMessage`.

```typescript
if (message.type === "system" && message.subtype === "permission_denied") {
  console.log(message.tool_name, message.decision_reason_type, message.decision_reason);
}
```